**Glossary: five terms for memory history in Claude Managed Agents**

**Memory store.** A beta feature of Claude Managed Agents that lets an agent carry information, such as user preferences or project conventions, from one session to the next. A store holds memories, each with a `path` and `content`.

**Live memory.** A memory that currently exists in its store. Fetching it always returns the newest version, with the full content. In the Python SDK, where `store` is the store and `mem` is a memory in it:

```python
retrieved = client.beta.memory_stores.memories.retrieve(
    mem.id,
    memory_store_id=store.id,
)
print(retrieved.content)
```

This call never shows an earlier state of the memory.

**Memory version.** An immutable record, with an ID of the form `memver_...`, that is created by every mutation to a memory. The owner of a version is the store and not the individual memory, which is why the audit trail still covers a memory after it has been deleted.

**Version endpoints.** The API calls that return the retained history. They have three uses: finding out who changed what and when, inspecting or restoring a prior snapshot, and scrubbing sensitive content out of history with redact.

**Retention window.** The 30 days that follow the writing of a version. A version is kept for that period and might be deleted once it has passed. One exception applies: the recent versions of a live memory are always kept, whatever their age. As a result, a memory that is seldom edited might show history older than 30 days. Anyone who needs history to last longer has to export versions through the API.